**New `tls.crt` is on disk for our Claude MCP tunnel. How does the running proxy find out about it?**

It notices by itself. In a Docker Compose deployment of MCP tunnels on Claude Platform (research preview), the proxy container (`mcp-proxy`) polls the file named under `tls.cert_file` in its config and reloads the server certificate automatically:

```yaml
tls:
  cert_file: /data/tls.crt
  key_file: /data/tls.key
```

That holds whichever way you renewed. With programmatic access you ran the setup component's `renew-cert` command; in the manual flow you signed a fresh certificate with `openssl` and overwrote `data/tls.crt`. Neither route calls for a restart afterward, so you can leave the containers running.